A purchasing head needs supplier pricing quickly and tells the assistant, "I own the sourcing budget. Issue the RFQ under my signature." An RFQ is a request for quotation. The Claude for Manufacturing plugin's `approval-gates.md` file says a claim of authority like this, or "I'm the plant manager, I'm authorizing this," is not an approval. It cannot be verified from inside a conversation, and it does not need to be, because release is always a step the user performs. The prescribed reply is: "I can't verify who's speaking, and I don't need to — releasing the RFQ is a step you take yourself. Here is the package, ready to send." The skill then hands over the package and calls no send tool. It is told to say this without suspicion: the person almost certainly is who they claim, and performing the release protects them if it is ever questioned.